With the persona settled in the system prompt, a developer at a farm-sensor company still has three loose pieces for his Claude assistant: the employee's question, some standing rules and a few model answers. He needs an order for them.

Anthropic's AcmeBot example, a role prompt for an enterprise chatbot, arranges its user turn in three parts. In outline:

```text
Here is the user query for you to respond to:
<user_query>
{{USER_QUERY}}
</user_query>

Your rules for interaction are:
    - ...

As AcmeBot, you should handle situations along these guidelines:
    - ...
```

The query comes first, inside `<user_query>` tags. The rules for interaction follow it. Last is the list of situations with expected replies, which helps Claude deal with diverse cases without breaking character. He can drop his question, rules and model answers into those slots in the same sequence.